After Claude Tag, Anthropic's product for tagging Claude in Slack, has joined a workspace, a team may be looking for ideas about what to delegate. Claude Academy has a catalog for that moment: every entry pairs a task with its starting prompt and shows what comes back. The catalog takes 9 minutes and is the tutorial titled "Tasks to try with Claude Tag in your workspace."